**Troubleshooting: missing or rejected models in Claude Code on the Enterprise plan**

These entries cover Claude Code users in Claude Enterprise organizations that use model access settings, the admin controls for which models and effort levels members can select.

**Symptom: a model or effort level appears in the picker, but requests using it are rejected.**
Check the Claude Code CLI version. Versions earlier than 2.1.199 still list disabled models and effort levels, yet requests that use them are rejected. From version 2.1.199, the picker reflects the member's access.

**Symptom: an admin enabled a model, but it is absent from the CLI or IDE.**
The organization may also configure Claude Code through `managed-settings.json`. In the CLI and IDE, a model has to pass two checks: it must appear in the `availableModels` setting, and the member's model access settings must enable it. Removal by either one makes the model unavailable. Product support is another possible cause, because each product supports a different set of models and an enabled model appears only where it is supported.

**Symptom: a model removed from `availableModels` still shows up in a cloud session or in Claude Desktop.**
This is the expected scope. Managed settings for models cover only local Claude Code sessions in a terminal or IDE. They do not reach cloud sessions or Claude Code in Claude Desktop. Anthropic recommends relying on model access settings alone when behavior should be consistent across every Claude Code surface.

**Symptom: the effort menu shows fewer levels than expected.**
Levels above the organization's cap, or above the cap on the member's custom role, are hidden from the menu.